**Disambiguating sibling tools in `build-mcp-server`**

The tool-design reference of the `build-mcp-server` skill, in the `mcp-server-dev` plugin, has advice headed "Disambiguate siblings". When an MCP server exposes two similar tools, each description should say when to use the other one. Its example pairs a lookup by ID with a lookup by email address, and the `get_user` description redirects callers who only have an email:

```
get_user      — Fetch a user by ID. If you only have an email, use find_user_by_email.
find_user_by_email — Look up a user by email address. Returns null if not found.
```